`x-mcp-header`, the tool-schema annotation from Model Context Protocol (MCP) proposal SEP-2243 (created 2026-02-04, Final) that designates parameters for copying into HTTP headers, places unequal duties on the two sides. Servers may use it or leave it out. Clients MUST support it: if a tool definition includes the annotation, a conforming client MUST mirror the designated parameter values into HTTP headers. The exception is a client on a transport other than Streamable HTTP, such as stdio, which MAY ignore the annotations entirely. The current MCP specification is authoritative over this historical SEP.